Debugging a bakery franchise's recipe-scaling tool, a developer pictures his repeated ingredient tables sitting as text files on a server somewhere, ready for the next request. He wants to know what is really kept between calls, and for how long.

With prompt caching on the Claude API's `/v1/messages` endpoint, two things are kept: KV (key-value) cache representations and cryptographic hashes of the cached content. They are held in memory, not stored at rest, for the cache TTL (time to live), a minimum of 5 minutes or, with the extended option, 1 hour. After expiry they are deleted promptly, though not immediately.

The prompts and Claude's outputs themselves are not stored under this handling, which is eligible for zero data retention (ZDR). Restrictions apply to Covered Models. Raw text may also be stored under a model's own retention requirements, to comply with law, or to combat misuse.